**`/v1/organizations/telemetry_destinations`: create and list**

This beta Claude API path supports two operations on an organization's telemetry destinations:

```
POST /v1/organizations/telemetry_destinations
GET  /v1/organizations/telemetry_destinations
```

Create a Telemetry Destination, the `POST`, registers an OpenTelemetry destination for the organization. List Telemetry Destinations, the `GET`, returns the organization's destinations newest first. The listing can optionally be narrowed so that it includes only the destinations that cover given workspaces.